**Multi-agent setups: every listed agent needs a supported model**

Consider a Claude Managed Agents (beta) agent that lists two predefined agents, one for subagent work and one for a workflow. Before tool calls in its sessions can run in the background while work continues, all three agents must use models that support this mode. Checking only the top-level agent is not enough. Subagent threads and workflow run threads are covered along with the primary thread by a single session setting, `async_tools`.